**Our brand typeface is listed by name in our Claude design system, but the slides come out in some other font. Shouldn't the name be enough?**

A name alone won't work. Claude can't use a font that is named on the design system's page but has no file behind it, which is why other fonts appeared in your slides. Open the design system and upload the font files in its Typography section. Fonts are among the things you can edit right on the page. A design system is the shareable page that teaches Claude your brand's colors, type and components, and it is in beta on Pro, Max, Ultra, Team and Enterprise plans.